Agent memory in Claude Managed Agents is provided by memory stores, a beta feature that carries information from one session to another. Without a store, a session begins with a fresh context by default, and whatever state the agent accumulated disappears once the session ends. A memory store holds the knowledge that should outlast a single session. Typical contents are user preferences, project conventions, mistakes the agent made earlier, and context about the domain it works in.